Suppose an analyst needs the busiest model-and-day pairs for the week starting September 1, 2026. The wanted output has a single row per model per day with usage, led by the highest `total_tokens`. From each row, the analyst reads `row.starting_at`, `row.group.model` and `row.usage.total_tokens`.

```python
client = anthropic.Anthropic()

rows = client.beta.organization.analytics.usage.list(
    starting_at="2026-09-01T00:00:00Z",
    ending_at="2026-09-08T00:00:00Z",
    time_bucket_width="1d",
    group_by=["model"],
    limit=10,
)

for row in rows:
    print(row.starting_at, row.group.model, row.usage.total_tokens)
```

This is the Python SDK's `client.beta.organization.analytics.usage.list` method, which calls Claude Platform's beta Usage and Cost Analytics API.